Some Claude Platform credentials take their permissions from a linked account. For the Admin API, which administers an organization's members, workspaces, invites and API keys, this describes a personal key or a service account key. Organization scope is the condition for using one there. A client has two places to send it, namely the `authorization: Bearer` header and the `x-api-key` header.